**Worked example: from an audit report to a weekly routine in Claude Cowork**

A marketing team has Claude Opus 5.5 in Claude Cowork audit 200 assets against its brand guide and legal sheet. The report groups violations by type, and each line carries the filename, the issue, the guideline value against the asset value, and a confidence rating. Part of it reads:

```
Color
email-header-march.png · banner is #0052B3 (guide: #004B9F) · high
social-tile-feb.png · gold reads close to #D4AF37 (guide: #C9A961) · medium

Required legal copy
event-banner-sf.png · "© 2024" (should be 2025) · high
webinar-promo-9.png · footer missing · high

Compliant: 189 assets pass all checks.
```

A short "less certain" block follows the count and lists items worth opening by hand. The gold on social-tile-feb.png appears there: it was estimated from tone, not from a printed hex value, and may be a JPG compression shift. A green on a partner deck is listed too, since it is absent from the guide but possibly an approved regional variant. The team reviews both items itself.

The high-confidence findings go to the tracker. Asana is connected here, and Linear serves the same purpose:

```
Create an Asana task in the Brand Compliance project for every high-confidence violation, assigned to the asset owner, with the filename, the guideline, and the corrected value in the description.
```

Satisfied with the rules and the grouping, the team saves them as a skill, which reduces the check to one line, and makes the skill a scheduled task in Claude Cowork:

```
Save this as a skill called brand-compliance-audit, then schedule it to run every Friday at 2pm and post the summary to #brand-ops.
```

Each Friday, Claude audits whatever is new in the folder and posts the result to Slack.